The founder of a small bakery chain has an income statement, a balance sheet and a cash flow statement on three tabs, and the cash figures disagree. He wants to know which numbers must match. The formula reference (`formulas.md`) of the 3-statement-model skill, part of the model-builder plugin in Anthropic's anthropics/financial-services repository, lists the ties under "Core Linkages":

```
Balance Sheet:        Assets = Liabilities + Equity
Net Income:           IS Net Income → CF Operations (starting point)
Cash Flow:            ΔCash = CFO + CFI + CFF
Cash Tie-Out:         Ending Cash (CF) = Cash (BS Asset)
Cash Monthly/Annual:  Closing Cash (Monthly) = Closing Cash (Annual)
```

Net income from the income statement (IS) starts cash from operations (CFO). The change in cash is the sum of CFO, cash from investing (CFI) and cash from financing (CFF). Ending cash on the cash flow statement (CF) must equal cash on the balance sheet (BS), and closing cash in the monthly view must equal closing cash in the annual view.